A tool in Lucia's Python MCP server lists a store's orders, and on a busy account it returns thousands of them in one response. She needs to know what a finished server should do with results that big.

Two items in the Code Quality checklist of the mcp-builder skill's Python MCP guide, in the anthropics/skills repository, apply. Pagination, which returns results a page at a time, must be properly implemented where applicable. Filtering options must be provided for potentially large result sets, so callers can narrow what comes back. The checklist's Strategic Design group also asks that response formats optimize for agent context efficiency. Since Lucia has other list tools, the guide's advice on reuse matters too: common operations like pagination and filtering should be shared, so she writes them once and calls them from each tool.